**Finding out which plugin directory failed to load**

When an entry passed with `--plugin-dir` does not load, a host using the Claude Agent SDK for TypeScript can read that entry's `path` from the session's `system/init` message. The typed support for this came in release 0.3.283, which extended the `SDKSystemMessage` type. The field that holds the information is `plugin_errors`.